**Q: I've been testing my Claude Code mod by starting a session and poking at it by hand. Is there an automated way, or do I always need to be logged in?**

You can automate it. Run `claude plugin test` from your shell and it executes the automated tests you've written for the mod. Each test loads the mod, fires the events that the mod's hooks handle in the same way Claude Code would, and then checks what those hooks did.

None of this needs a session, a sign-in, or a network connection, so you catch a problem before it ever reaches a real session. For a mod in a directory named `first-mod`, run the command from that directory:

```bash
claude plugin test
```